**`&`, `wait` and retry sleeps in a Claude Code setup script**

In a Claude Code cloud setup script, `&` and a final `wait` run independent installs in parallel instead of serially. That helps the script stay within the roughly five-minute budget for building the environment cache. The script names here are placeholders:

```bash
./install-first.sh &
./install-second.sh &
wait
```

Long retry sleeps should come out of the script too, since a stalled retry loop counts against the same budget.